**Does the SDK ship a dialog for human approval, or do I write the wording myself?** *Python, browser toolset, brand new to this.*

Asking the person is your code's job. In the documented example for Claude's beta browser toolset, the `confirm` callable builds a question and hands it to a function you supply, `ask_user()` (TypeScript: `askUser()`). The question should contain the member, the page's URL and the call's input:

```python
def shown(value: object) -> str:
    return json.dumps(value, ensure_ascii=True, indent=2)

# inside confirm(context)
name = context.member
detail = shown(context.input.to_dict())
page = context.tab_url
where = shown(page) if page else "a tab with no URL"
question = f"Allow {name} on {where}?\n{detail}"
return ask_user(question)
```

The phrase "a tab with no URL" covers a missing URL. `shown()` escapes characters outside printable ASCII, because the URL and input can hold page text.